For a climbing gym's training-advice bot, the developer has built his own list of awkward prompts and has been grading Claude Sonnet 5's replies by hand. The list is short, and he would like to read what evaluation was done on the model itself and what was decided about deploying it.

That material is in the Claude Sonnet 5 system card, at https://www.anthropic.com/claude-sonnet-5-system-card. A system card is the document that presents a model's safety evaluations and the deployment decisions made for it, which are the two things he is after.

This card is for Claude Sonnet 5, the model with the Claude API ID `claude-sonnet-5`, released June 30, 2026. Claude Sonnet 5 is now a legacy model, so he should note which version he reviewed in case the gym's bot later moves to Claude Sonnet 5.6, the current Sonnet model.